**Large cache reads on every turn of an agent loop**

About 148K to 153K tokens were read from cache on each of turns 3 through 11 in an agent run published in the Claude Cookbook on August 9, 2026. The bulk of that was a single claims ledger of roughly 135K tokens, returned by a tool and written to cache only once. The run shows a limit of prompt caching on the Claude API: it spares the reprocessing of repeated content, while the content itself still occupies the context window at full size.